**The /seo-check command**

`/seo-check` is a slash command in the SearchFit SEO plugin for Claude Code. According to the plugin's marketplace listing, running it gives a quick, scored evaluation of any HTML page for SEO (search engine optimization). It is the first command that the listing's usage instructions mention.

```
/seo-check
```